A board member at a mid-sized logistics firm has been handed a security document from an AI company. She wants to know whether following it would let the firm declare its new software agents safe. The document is Anthropic's guide "Zero Trust for AI agents," and it does not make that promise. Its purpose is to show how to apply Zero Trust to agentic deployments while addressing current threat vectors. Anthropic describes the guide as reflecting its current thinking on agent security architecture. It is offered "as a framework for your own evaluation, not as legal, compliance, or security assurance for any particular environment." The board member can ask her security team to use the guide's patterns when they evaluate the firm's agent setup, but the judgment about that particular environment remains the firm's own work.